A wedding-invitation app asks Claude for an HTML design, and the developer's eval runner stores each result three ways to be safe: the HTML file, a screenshot of it, and a fenced code block left in the response text.

The claude-api skill's eval format (`/claude-api build-eval`) wants one copy. An output artifact goes into `Turn.attachments`, the attachments list on the trace turn, a single time, and the full report viewer (`build-report.mjs`) renders it from there.

```json
{"role":"assistant","content":"...","attachments":[{"kind":"html","ref":"baseline/out/case_3.html"}]}
```

The screenshot step should be dropped, and the fenced block should not be relied on. On any turn that already carries attachments, the full viewer suppresses the toggle it would otherwise offer for rendering fenced blocks inline, which makes the structured slot the single source. The lite report renders no artifacts and links the trace file instead.